**Errors from Remove Federation Rule Workspace**

Remove Federation Rule Workspace, the Claude API endpoint that disables a workload identity federation rule for a workspace, can return the error code `sandbox_egress_restricted` with HTTP status 403. The code is the value of `error.details.error_code` in the response body. Like any Claude API method, the endpoint can also return the general HTTP errors.